# Questions about exit code 2 in Claude Code hooks

In Claude Code, a command hook exits with code 2 to object to an event. These answers cover events where the result is easy to guess wrong.

**Can a hook keep Claude working?** Yes. Exit 2 from a `Stop` hook prevents Claude from stopping and continues the conversation. `SubagentStop` prevents a subagent from stopping, and `TeammateIdle` keeps a teammate working rather than idle.

**Does that hold for `StopFailure` and `Interrupt`?** No. Claude Code ignores their output and exit code, with `terminalSequence` as the one exception.

**What happens to tasks?** Exit 2 on `TaskCreated` rolls back the task creation. On `TaskCompleted`, the task isn't marked as completed.

**Can a hook reject a configuration change?** A `ConfigChange` hook that exits 2 blocks the reload following the change. This doesn't apply to `policy_settings`.

**Can a hook stop an elicitation dialog during MCP tool execution?** Exit 2 on `Elicitation` declines the request, so no dialog appears. On `ElicitationResult`, exit 2 blocks the response, turning the action into decline.

**Will exit 2 affect `Notification` or `Setup`?** No. Both the exit code and stderr are ignored for those two events. For `InstructionsLoaded`, the exit code is ignored.

**Can it undo an added directory or hide a message?** Neither. The directory is already added when `DirectoryAdded` runs, and stderr goes to the debug log. With `MessageDisplay`, the original text is displayed.